An unexpected message reaches Sofia, an indie app developer, with the subject `Security alert: new trusted device added to your Claude account`. She signed in on a new tablet last night but wants to be sure that is the cause.

The email comes from Trusted Devices, the off-by-default setting on Pro, Max, Ultra, Team, and Enterprise plans that requires a verified device for Claude Code Remote Control sessions. A member gets it when a device enrolls. Sofia opens **Trusted devices** at claude.ai/settings/account to compare name, platform, and enrollment date. If the sign-in wasn't hers, she should revoke the device, and removing it revokes its credential immediately.

Some browsers with a device-bound sign-in, tied to a key stored on the computer, don't trigger the email and might not be listed. She logs those out under **Where you're logged in**.